Which parts of a fresh installation are active before anyone touches a setting? An engineer building a leak-detection assistant for a water utility is asking this because she wants to know whether scripts from the agent could execute on the main server.

They can. Self-hosted Claude Managed Agents includes dynamic workflows, a beta feature that runs agents' scripts inside your server. It is on by default and remains enabled unless you turn it off.

This is the opposite of features such as MCP servers, Git repositories and web tools, which are off after installation until you set them up. The engineer should therefore make a deliberate decision about dynamic workflows: keep the feature on, or turn it off if agents' scripts shouldn't run inside the server.